**Q: Before shipping a prompt that gets Claude Fable 5.1 to group its tool calls, I want to measure the gain. Should I expect my accuracy scores to move?**

Look at efficiency numbers instead. In coding and computer-use loops, Claude Fable 5.1 might request independent tool calls one per turn when the task only implies them, and that pattern doesn't affect answer quality. What it does affect is the price of getting there: each additional turn spends tokens, adds a round trip to the Claude API, and lengthens wall-clock time. Batching, where the model requests the independent calls together in a single response, removes those extra turns. Token use, number of round trips and elapsed time are therefore the measurements that match what batching fixes.